A theater company's program-notes agent edits text files and searches the web for playwright biographies. Old file views can go, but the biographies should stay in view all session. The developer is unsure which label to list as protected: `web_search_20250305` or `web_search`.

Tool result clearing (`clear_tool_uses_20250919`), a strategy of the beta context editing feature on the Claude API, has an `exclude_tools` option for this. It identifies a tool by its `name`, not by its versioned `type`, so the right entry is `web_search`. In Python:

```python
response = client.beta.messages.create(
    model="claude-opus-5-6",
    max_tokens=4096,
    messages=[{"role": "user", "content": "Draft notes for our Chekhov season"}],
    tools=[
        {"type": "text_editor_20250728", "name": "str_replace_based_edit_tool"},
        {"type": "web_search_20250305", "name": "web_search"},
    ],
    betas=["context-management-2025-06-27"],
    context_management={
        "edits": [
            {"type": "clear_tool_uses_20250919", "exclude_tools": ["web_search"]}
        ]
    },
)
```

Web search is kept from being cleared, while results from `str_replace_based_edit_tool` remain eligible.